A lead who wants guidance on using Claude across the software development lifecycle (SDLC) has two ways to get the same playbook. One is a single page on the Claude blog that holds the whole text. The other is 1.5 hours spread over 14 lessons on Claude Academy, with no completion badge offered at the end. That course is named "The AI-native SDLC playbook".